`context_management` is where compaction is configured in the Claude API. Its `edits` list takes an entry of type `compact_20260112`, and the entry's `trigger` has the type `input_tokens` and a token `value` at which the earlier conversation is summarized. The minimum threshold is 50K tokens. The configuration goes together with the beta `compact-2026-01-12`. These Python arguments set the trigger at 180,000 tokens:

```python
betas=["compact-2026-01-12"],
context_management={
    "edits": [
        {
            "type": "compact_20260112",
            "trigger": {"type": "input_tokens", "value": 180_000},
        }
    ]
},
```